**Does certificate renewal for a Claude Platform MCP tunnel have to reach the Tunnels API? I assumed each new cert gets uploaded somewhere.**

It doesn't. The upload you're thinking of concerns the CA certificate, which `setup init` generates and registers with the tunnel during provisioning. Renewal is a different operation: `setup renew-cert` takes the CA that is already stored and uses it to sign a fresh server certificate, the one the tunnel proxy presents during inner TLS. The command makes no API calls while doing this. Under Docker Compose it looks like this, with your own directory in place of `dir:/path`:

```bash
docker compose run --rm setup renew-cert --output=dir:/path
```

Keep in mind that MCP tunnels on Claude Platform are still in research preview.